Whether you reach Claude Managed Agents through Claude Models on Google Cloud (Anthropic managed), Claude Platform on AWS, or the Claude API, you can keep tool execution in your own infrastructure. The status is beta on all three, and picking a different model does not change it, since beta applies across all models. The feature that provides this is self-hosted sandboxes.